A Claude Desktop 3P app that was just started and can't connect to the organization's inference provider may be missing its configuration, which it has to download first when the Enterprise Admin Console manages it. Losing the connection to Anthropic later is different, because an app that is already open continues to work. The host that the device needs to reach at launch is `api.anthropic.com`.